**Revocation of an MCP tunnel CA: an immediate cutoff**

Revocation of a certificate authority (CA) on a Claude Enterprise MCP tunnel applies the moment it is made. Every install whose server certificate still depends on that CA begins failing requests, and the failures continue until an Owner (Owner or Primary Owner in claude.ai) adds the CA again or you replace it. For that reason, a CA replacement keeps the old CA active until a tool call through the tunnel has passed as a test.